The **Your own CA** part of the certificate setup is what you repeat when the first install of a Claude Enterprise MCP tunnel fails with `the CA that you supply is not usable`. Both deployment methods have this part, so use the Helm certificate setup or the Docker Compose certificate setup, whichever matches your install. Go through it again with the new certificate authority (CA) in place of the one that setup refused.